**Keeping Claude's member list in step with the company directory**

Every Friday, an identity engineer at a retailer compares the staff directory with the Claude member list, adding joiners and deleting leavers by hand. SCIM provisioning replaces that chore for organizations with single sign-on configured, and it's available only on the Claude Enterprise plan.

With SCIM directory sync enabled, members assigned to the Anthropic app in the Identity Provider are provisioned automatically, up to the total number of seats on the plan. On plans with multiple seat types, the types are distributed from highest to lowest available. On single-seat Enterprise plans, all users automatically get the Enterprise seat.

Departures are covered too: a member who is removed from the Identity Provider is automatically removed from Claude. Because provisioning stops at the plan's seat total, an Owner or Primary Owner must make sure enough seats exist for the people being assigned.